Marcus runs observability for an engineering group that uses Claude Code across dozens of repositories. His dashboards receive Claude Code's OpenTelemetry metrics and events, and his manager asks which repositories the activity comes from. He needs the telemetry to carry repository information.

The variable that does this arrived in Claude Code 2.1.269: `OTEL_METRICS_INCLUDE_REPOSITORY`. It tags OpenTelemetry metrics and events with `vcs.*` repository attributes, that is, attributes whose names begin with `vcs.`.

A second variable matters for commits. Commit events get `vcs.ref.head.*` attributes with `OTEL_LOG_TOOL_DETAILS`. If Marcus wants those attributes on commit events as well as the repository tags on metrics and events, these are the two names involved:

```
OTEL_METRICS_INCLUDE_REPOSITORY
OTEL_LOG_TOOL_DETAILS
```